For a simple lookup question, a developer might try to stop the model from thinking, or cap its thinking with a token budget. Both attempts earn a 400 from the Claude API on Claude Opus 5.5, Claude Sonnet 5.6 and Claude Opus 5.6, whatever the effort: these models reject `thinking={"type": "disabled"}` and any thinking budget. They accept `{"type": "adaptive"}` or no `thinking` parameter at all, with identical behavior. The control that remains for depth starts at `medium` and is called `output_config.effort`.